# Worked Example: One Grant Cycle with the Claude for Nonprofits Skills

Consider a hypothetical nonprofit with a small development team seeking support for a program. The skills in Anthropic's Claude for Nonprofits plugin map onto its grant cycle as follows.

1. **Prospecting.** The team uses the funding skills to find funders.
2. **Reading the call.** When a grant call appears, the team asks for a breakdown of it.
3. **Drafting.** The skills draft a proposal from the nonprofit's own material.
4. **Follow-through.** The funding skills help with meeting prep, thank-yous, and reports.
5. **Telling the story.** The marketing skills can turn a report into a deck, plan a campaign for the team that the nonprofit has, and draft in the organization's voice.
6. **Checking.** Before anything goes out, the marketing skills give it a second read.

Two organizations quoted by Anthropic describe related experience. StriveTogether called the nonprofit skills "a helpful administrative tool." It said that they help it find funding opportunities, connect a funder's goals to its programmatic work, and pull relationship history from its CRM, the system that holds its relationship records. StriveTogether said that this lets its team spend more time strengthening relationships.

Start Early commented on the scope of the skills. Claude first helped its staff save time on tasks like formatting, it said, and the nonprofit skills go further by "offering a vision of how AI can support whole workflows instead of single tasks."